For her final-year project, a computer science student named Amara is building a study-group app on Convex with Claude Code. Her plan calls for database tables, logins, live chat, uploaded lecture notes, nightly reminders and a small tutoring assistant. Before adding anything to her setup, she wants to know whether a single add-on spans all of that work.

The marketplace listing on claude.com for the Convex plugin, the official plugin that Convex makes for Claude Code, names seven areas: backend development, schema design, real-time features, auth, file storage, scheduled jobs, and AI agents. Her tables fall under schema design, logins under auth, and chat under real-time features. The lecture notes are file storage, the reminders are scheduled jobs, and the assistant belongs to AI agents. By the listing's own description, each item in her plan sits within a named area.